Family history research is the hobby behind a small Python app. A server on the author's computer offers a name search, some saved interview instructions and transcribed letters. She can fetch all three, yet none arrives in a form that a request to Claude accepts.

Her server uses Model Context Protocol (MCP), and the Anthropic Python SDK converts its output with four client-side helpers. They come with `pip install "anthropic[mcp]"` on Python 3.10 or later:

```python
from anthropic.lib.tools.mcp import (
    async_mcp_tool,
    mcp_message,
    mcp_resource_to_content,
    mcp_resource_to_file,
)
```

For the name search, `async_mcp_tool(tool, mcp_client)` converts an MCP tool for use with `client.beta.messages.tool_runner()`. A saved instruction is an MCP prompt, and `mcp_message(message)` converts one of its messages to Claude API message format. The letters are MCP resources: `mcp_resource_to_content(resource)` yields a content block to include in a message, while `mcp_resource_to_file(resource)` yields a file object for upload.